**Q: I've built a couple of MCP servers and still hesitate over tool versus resource versus prompt. Is there a quick rule?**

Match your need to one of three cases. To give Claude new capabilities, use tools, which are functions that Claude decides when to call. To get data into your app for the UI or for context, use resources, which your application code decides when to fetch and how to use. To create predefined workflows for users, use prompts, which users trigger through actions like button clicks, menu selections or slash commands. Treat this as a high-level guideline for choosing among the three core MCP (Model Context Protocol) server primitives, and apply it to your specific use case.